`messages.append({"role": "assistant", "content": response.content})` is the step that stores a paused compaction before the second Python SDK call. The pattern applies to threshold compaction, the Claude Messages API's beta summarization feature. The stop reason test below does not catch a refusal, and if no summary was written the original messages must be kept.

```python
client = anthropic.Anthropic()
messages = [{"role": "user", "content": "Audit my test suite"}]
response = client.beta.messages.create(
    betas=["compact-2026-01-12"],
    model="claude-opus-5-6",
    max_tokens=16000,
    messages=messages,
    context_management={
        "edits": [{"type": "compact_20260112", "pause_after_compaction": True}]
    },
)
if response.stop_reason == "compaction":  # misses refusals
    messages.append({"role": "assistant", "content": response.content})
    response = client.beta.messages.create(
        betas=["compact-2026-01-12"],
        model="claude-opus-5-6",
        max_tokens=16000,
        messages=messages,
        context_management={"edits": [{"type": "compact_20260112"}]},
    )
```